You have a new connect token from an Owner and you manage the Secret for your Claude Enterprise MCP tunnel's Helm install without a secrets tool. Run this Bash command and enter the token at the prompt:

```bash
(
  printf 'Connect token: '; read -rs TOKEN; echo
  [ -n "$TOKEN" ] && printf %s "$TOKEN" |
    kubectl -n mcp-tunnel create secret generic "tunnel-connect-$(date +%Y%m%d%H%M)" \
      --from-file=connect-token=/dev/stdin
)
```

An empty entry creates nothing. Otherwise the output names a new Secret that begins with `tunnel-connect-` and ends in a timestamp, and that name is what you set in `tunnel.connectTokenSecret`. Installs with a different name use it instead of `mcp-tunnel`. Inside the Secret, the token sits under the key `connect-token`.